**Q: I want a second team's channels to use our authorization server with Claude Tag, so I went to add the same token endpoint again. Why won't it let me?**

An authorization server can be connected only once in your organization's **Federated agent access** settings. The **Connect an authorization server** dialog checks for an existing connection before it registers anything. If one of your bundles already holds a server with that token endpoint, it shows "This token endpoint is already connected. Manage it from the Authorization servers section."

You don't need a second connection to reach the other team. The server is connected in a bundle, so apply that bundle in more places and the server becomes usable in more channels.